**Worked Example: Preparing for a Client Meeting with Wealth.com in Claude**

A financial advisor has a client meeting coming up and uses the Wealth.com plugin for Claude to prepare. The Claude marketplace listing says the plugin is built for the advisor workflow, in which questions are asked in plain language. The requests below are illustrations of that style.

**Find the client.** The advisor asks Claude to look up the client by name. The listing states that any client in the advisor's book can be looked up, and that a complete picture of the estate comes back in seconds, with no tab switching and no searching through PDFs.

**Review the estate.** Next comes a request such as "Walk me through this client's estate snapshot." An estate snapshot is the plugin's term for a view of one client's estate.

**Check for problems.** The advisor follows with "Flag any planning risks and gaps." This is the second of three requests that the listing gives as examples.

**Draft the meeting material.** The final request is "Draft an executive summary for the meeting." The listing describes this summary as something an advisor can bring straight into a client meeting.

Two conditions apply across the whole exchange, according to the listing. The answers are grounded in the clients' actual documents and estate data, and all of the work takes place within the firm's authenticated Wealth.com access.